A box labeled **Other AWS accounts** looks like the obvious place to let Anthropic in. The developer of a used-camera pricing tool, creating an AWS key for Claude to use, has her cursor in it and is hunting for an account number to type.

She should leave it blank. When creating a key for customer-managed encryption keys (CMEK) in the AWS KMS wizard, three things stay empty: key administrators, key users and **Other AWS accounts**. The access comes from the key policy she prepared. Its `AccountRootAdmin` statement gives her AWS account full admin control through `kms:*`, and its other two statements give Anthropic's IAM role `kms:Encrypt`, `kms:Decrypt` and `kms:DescribeKey`.

She clicks **Next** through both permission steps. At **Edit key policy**, she clicks **Edit** and replaces the wizard's whole policy with her own.